An MCP tool call in Claude Managed Agents on Amazon Bedrock (beta) can end with an error result when the MCP server asks a person to act (an elicitation) and the session does not qualify for one. A session with a `role_actor` in `created_by` is one such case. Qualifying takes both a session created by a person and an agent naming a gateway that accepts that person's token. Only on those sessions does the service send the `agent.mcp_elicitation` event.